**Aren't the model settings in the compliance feed always org-wide? I've been ignoring the `principal_*` fields.**

Start reading them, since these changes can target just one role. Three activity types from the Compliance API's `GET /v1/compliance/activities` use them: `org_model_default_updated`, `org_model_low_agentic_mode_updated` and `org_model_router_updated`. In each, `principal_type` gives the scope. The value `"org"` means the entire organization, `"rbac_role"` means a single role, and `"unspecified"` can also occur. The companion string `principal_id` identifies the particular organization or role affected. If you skip both fields, a change made for one role will look like a change for everyone.